**CLI worker or SDK worker: which one for self-hosted Claude Managed Agents when we're on Claude Models on Google Cloud (Anthropic managed)?**

Neither. With Claude Models on Google Cloud (Anthropic managed), you implement your own worker rather than using the `ant` CLI worker or a Python, TypeScript, or Go SDK worker.

Implementing your own means calling the Environments Work endpoints directly and doing what the SDK workers do. Among other tasks, your code acknowledges each work item, sends heartbeats, downloads the agent's skills, runs only the tool calls that the session's permission policy allows, returns results as `user.tool_result` or `user.custom_tool_result` events, and stops the item at the end. The `environments` code in the SDK repositories still serves as a reference. Managed Agents is a beta feature.